A support lead at a software company sees Claude running in an environment that nobody picked for her Slack channel and wants to know why. In Claude Tag, the nearest settings level that sets a value decides `enabled`, `environment_id`, `guest_policy` and `model`. The channel object returned by the beta Claude API endpoint `POST /v1/organizations/claude_tag/slack_channels` includes `sources`, which names the level behind each value in `settings`; with `include_inherited`, those are the values that apply. Among the source types, `slack_channel` means the channel itself and `slack_workspace` means a workspace, whose identifier starts with `slws_`. `slack_parent_channel` means the channel that a code channel was started from. A parent channel contributes only `instructions` and `environment_id`, so it could explain her environment but never the model.